After a long shift, a moderator at a gardening-advice chatbot has an overall conclusion about eight flagged messages and separate notes on just one. The developer's form refuses to submit until all eight have their own judgment.

The form is stricter than Enterprise Frontier Safeguards (beta) on Claude Platform requires. Those messages make up a Safety Case, and the top-level `determination` in the team's response file speaks for the whole case. The `verdicts` list is optional and can cover only some messages:

```json
"verdicts": [
  {
    "item_id": "msg_01XFDUDYJgAACzvnptvVoYEL",
    "determination": "violation",
    "policy_category": "bio"
  }
]
```

Each entry needs `item_id` and `determination`, and `policy_category` is an optional addition with `violation`. The form should instead block three things that invalidate the file: `verdicts` set to `null`, an `item_id` listed twice, and an `item_id` from outside the Safety Case.